**Latency report layout for a Claude API workload**

The latency optimization report keeps a fixed section order and leaves the rest flexible:

1. Today's speed
2. Results
3. What was assumed
4. Where the time goes
5. What was tried
6. What's left, and the next step

"What was tried" covers the options looked at for the Claude API workload and what happened with each of them.